Chaining workflows, which split a large task into sequential, focused requests to Claude, are particularly useful in two related situations. One is a complex task that comes with many constraints. The other is a prompt whose requirements Claude isn't consistently following. Writing a technical article under a long list of "DO NOT" instructions shows both: the rules are numerous, and Claude sometimes still violates them.